Thinking in a continued response follows a specific rule under fallback credit, the Claude API beta in which a retry on a fallback model redeems a token from a refusal. A continued response is a retry that sends back the refused partial output. Thinking stays on only when that output ended with a server tool result or an MCP tool result. Otherwise, the fallback model resumes the text directly.